The connection to megascenes.com in one Claude marketplace plugin belongs to a component named Megascenes Upscale. Beside it sits a second component, image-upscaler, written in lowercase with a hyphen. These two parts make up the included contents of Image Upscaler, the plugin that enlarges, enhances and sharpens images from a user's MegaScenes library to 2x or 4x.